**How organization rate limits are grouped in the Claude API**

A family of models shares one set of limiter values, and so does an API-surface category like the web search tool or the Message Batches API. The Claude API calls each of these units a rate-limit group. When you call List Organization Rate Limits (`GET /v1/organizations/rate_limits`), you receive one entry per group, with that group's limiter values inside it.